**Writing a parser for the workspace list. It's a bare JSON array, right?**

No, the array is wrapped in an object. The Claude API's List Workspaces endpoint (`GET /v1/organizations/workspaces`, beta organization API) responds with four top-level fields:

- `data`: an array of `BetaWorkspace` objects, which are the Workspaces themselves.
- `first_id`: the first ID in `data`, a string or null.
- `last_id`: the last ID in `data`, a string or null.
- `has_more`: a boolean saying whether more results exist in the page direction you requested.

Read the Workspaces from `data`, and check `has_more` to decide whether another request is needed.